Changes that span a whole Claude organization are beyond a usual sign-in with the `ant` CLI, which works in a single workspace. An admin sign-in can make them. Two prerequisites apply: your `ant` installation must be the latest version, and you must have the admin role to sign in with the scope involved, which is `org:admin`. After that you can run the organization commands for the Admin API, for example `ant organization:users list` to see who the members are.